Trace a user profile back to the Claude API organization that created it, and you have found where its Verification Portal enrollment link must come from when your deployment is on Microsoft Foundry and hosted on Anthropic. The link, which lets an end customer connect the profile to their own Anthropic organization, can't be requested through Foundry itself, because Microsoft Foundry doesn't offer `POST /v1/user_profiles/{id}/action_urls`.